The calling panel shows up in the recruiting agency's web app exactly where it should, but the app never learns that a call started or ended. Luis, the front-end developer, can see the frame on screen and has nothing in his event log.

The fast decision tree in the Zoom plugin's Zoom Phone preflight runbook lists this symptom: "Smart Embed iframe visible but no events -> missing init sequence or bad origin filtering." Smart Embed is the Zoom Phone integration surface loaded through an iframe or script.

That gives Luis two places to look. He checks whether the init (initialization) sequence is actually there, and he checks whether his origin filter is wrong. Removing the filter is not the fix, because the same runbook's security controls require Smart Embed `postMessage` handling to enforce a trusted origin.